A user-supplied runner, meaning an eval script that the developer brings to `/claude-api hillclimb`, needs two checks before round 1 of tuning a Claude-powered app. One confirms the served model by reading `model` from a response. The other confirms that request retries back off with jitter and are counted instead of being absorbed. Only a runner of this kind calls for the manual work, because `runner-scaffold.mjs` asserts both properties by default.